**Does every console change force a relaunch?**

*I've been telling my team that any edit in the Enterprise Admin Console means restarting Claude Desktop. Right?*

Not quite. In a Claude Desktop 3P deployment managed from the console, several settings reach the running app with no relaunch; the token limit and the banner are two examples. From Claude Desktop 20.10192.0 onward, switching Auto mode on or off joins that group, as does turning on artifacts, Design, or Slides.

There is one catch. When some other change does need a relaunch, a feature you turn on waits for that relaunch. For example, if you enable Slides while a relaunch-only change is pending, users get Slides after they relaunch.